A biostatistician drafting a blood pressure trial expects some participants to leave before the final measurement, and she wants to show whether the result survives different guesses about their outcomes. Anthropic's clinical-trial-protocol skill, in the anthropics/healthcare GitHub repository, lists five sensitivity analyses for protocol Section 9.4.10 in its step file `04-protocol-operations.md`:

1. Complete case uses observed outcomes only, under the MCAR (missing completely at random) assumption.
2. Worst-case gives the intervention arm the worst outcome and the control arm the best, which is conservative.
3. Best-case gives the intervention arm the best outcome and the control arm the worst, which is optimistic.
4. Tipping point identifies the assumptions that would change the conclusions.
5. Pattern-mixture models outcomes by missingness pattern, if missingness is potentially informative.

These analyses accompany the primary missing-data approach. The skill's README warns that generated protocols do not substitute for professional biostatistician review.